**Worked Example: How an Amira Comprehension Dialogue Is Built and Delivered**

Amira, the AI reading tutor from Amira Learning, implements voice-based AI dialogues and comprehension conversations for elementary students, according to Anthropic's customer case study. This example follows one comprehension skill: explaining the influence of the setting on the plot.

**Step 1: match the skill to a passage.** Amira uses Claude for content analysis, which pairs specific comprehension skills with appropriate texts. For the setting skill, Claude might select a story whose setting is vivid and rich.

**Step 2: create the instructional content.** Claude generates questions, hints and response pathways. It also powers the comprehension dialogues themselves, in which Amira asks about passages the student has read and focuses on skills aligned with educational and state standards.

**Step 3: prepare responses ahead of time.** Ran Liu, Amira's Chief AI Scientist, said the possible responses are "pre-generated and carefully reviewed offline using Claude."

**Step 4: run the session.** The student takes a turn in the conversation. Amira then picks its reply from a curated set of dozens of possible responses, an arrangement Liu calls a closed-loop system. More broadly, the case study says Amira decides in the moment how to coach a student, providing hundreds of science-based interventions that support reading growth.

**What does not happen in step 4.** Liu stated that Amira never does public LLM (large language model) inference during student sessions, that it is fully FERPA-compliant, and that it sends no identifiable information to any external machine learning services.

According to Liu, the design enables dynamic and engaging interactions while Amira keeps strict control over educational quality and safety.